**We repriced our eval results using Claude API cache billing and the saving dropped a few points. Did we break the comparison?**

Probably not. An eval harness's token ledger may count cache reads and writes differently from the Claude API, which bills cached tokens by exact token counts from the cache breakpoints. In one measured migration, the ledger showed a cost reduction of -43% versus the old-model baseline. Re-pricing both arms, meaning the new configuration and the baseline, the way the API bills shrank that to about -40%. The comparison is like-for-like under either accounting, provided both arms use the same basis. Check how your ledger prices cache reads and writes before quoting absolute costs, since ratios on one basis are more robust than absolutes.